Over the weekend, a museum's cataloguing agent on Claude Platform describes scanned photographs with no staff on duty. Its developer has been counting tokens by hand across requests and killing the loop at a threshold, which leaves records half-written. A task budget fits this job. It is one token allowance shared by every request in the agent loop, and the model sees it counting down, so it can pace its work to what remains. It is a signal rather than a stop: nothing enforces it, so it works best alongside an enforced limit such as a task timeout in the application's code. Task budgets suit unattended loops like this one. They count tokens, though, and limit elapsed seconds only indirectly, so where a user is waiting, a limit in seconds matches the problem better.